Editors at a magazine publisher upload big manuscript files to Claude. The web server in front of the company's screening service rejects oversized bodies, and on heavy upload days all screening halts.

The cause is how Claude Enterprise Inference hooks treat an HTTP `413` from your AI security server, the endpoint that returns allow or deny verdicts: it counts as a failure. With file checks (beta) running and **Send file content** on, repeated large uploads to a server that refuses large request bodies can trip the circuit breaker, which stops checks of every kind. Prompts and files then either fail or go uninspected, according to your **Failure handling** setting.

The fix is to make the server accept the full request size. Where that isn't possible, lower **Largest file size (MB)** until file frames stay under the size the server accepts.